**I set `inferenceCredentialKind` to `interactive` and filled in three of the Bedrock SSO keys. I expected Claude Desktop on 3P to fall back to something else, but it won't connect at all. Why?**

With `inferenceCredentialKind` set to `interactive`, an incomplete set of keys makes the configuration invalid. In-app AWS sign-in for Amazon Bedrock requires all four `inferenceBedrockSso*` keys. When only some are present, Claude Desktop on 3P logs an error that names the missing keys and does not connect until they are supplied. Check the application log for that error, add the keys it lists, and deploy the corrected configuration. The fallback you expected happens only when `inferenceCredentialKind` is not set.